An operations engineer at a travel startup wants structured logs for failed Claude calls. Her Java service currently runs regular expressions over exception text to pull out the kind of error and an identifier for the request, and the patterns keep breaking.

The Anthropic Java SDK offers methods for those values. Version 3.5.0 (2026-11-04) added six of them to `AnthropicServiceException`: `errorCode()`, `errorDetails()`, `type()`, `apiMessage()`, `requestId()` and `workspaceId()`. The release also added error details types and new error type values. On 3.5.0 or later, she can replace the parsing with direct calls:

```java
static void report(AnthropicServiceException e) {
    System.err.println(e.type() + " " + e.errorCode() + " " + e.apiMessage());
    System.err.println(e.errorDetails());
    System.err.println(e.requestId() + " " + e.workspaceId());
}
```

During the upgrade she should also check her catch blocks, because statuses 408, 409, 412, 413, 431 and 499 stopped throwing `UnexpectedStatusCodeException` in that version.